**Every hook in one Claude Code settings file fails to load**

When all the hooks from a settings file are absent from `/hooks`, look for an invalid-setting report at the start of an interactive Claude Code session, or run `claude doctor` from the terminal. A single array value can explain it. Under `PreToolUse`, `PermissionRequest`, or `PreSkillShellCommand`, such an array stops the rest of that file's hooks from loading along with its own hook. The field to correct is `matcher`, the hook's tool-name pattern, which accepts a single string like `"Edit|Write"` and never an array.